When the maintenance lead says "work order," he means a repair job on a machine. When the scheduler down the hall says it, she means a job to make parts. He wants to be sure that software combining data from both systems does not mix the two up.

Claude for Manufacturing, a plugin in the GitHub repository anthropics/claude-plugins-official, addresses this in its handoff contracts, the files in `shared/contracts/` that define the data one skill emits and another consumes. Production work orders and maintenance work orders are kept as separate fields with separate names. The contracts README gives the reason: they are different records, and the two systems use the same word. A skill reading the payload can tell from the field name which kind it has received.